**Does one failing fallback model end a streamed retry?**

No. With three entries listed and the request to the first one failing, the second is tried next, and it receives the refusal's credit token. A failure there passes the token on to the third. Only after all three have failed does the chain end, and what reaches your code is the refusal. This describes streaming Create a Message calls made through the beta namespace and handled by the Claude SDKs' client-side refusal fallback middleware, which is in beta.